**No managed MCP server starts in Claude Desktop**

When none of an organization's managed MCP (Model Context Protocol) servers start and the MCP tools of plugins are blocked too, one cause to check is a repeated server name. Claude Desktop cannot read the list at all if two of its entries share a name. The list in question is the managed configuration key `managedMcpServers`, and the v5.1231.0 notes of 2026-11-10 told administrators to keep each server in one entry. Merging the duplicates into a single entry removes the conflict.